When results run to millions of rows, Claude needs ways to aggregate them, pivot them and filter them, and sometimes a way to move the output into other tools. Enriching worksheets and exporting them for use elsewhere covers that last need. Both sets of abilities come from Rippit, the plugin for large datasets listed on the Claude marketplace.